`aws-external-anthropic:GetSkill` is one AWS IAM action with four read routes behind it on Claude Platform on AWS. It permits `GET /v1/skills/{id}` for a skill, `GET /v1/skills/{id}/versions` for its versions, `GET /v1/skills/{id}/versions/{version}` for one version, and `GET /v1/skills/{id}/versions/{version}/content` for that version's content. It does not permit creating a skill. That request, `POST /v1/skills`, needs `aws-external-anthropic:CreateSkill`.